Planning a small alerting script, an engineer at a moving-company quoting platform assumes that he'll hear about brand-new files only, so he adds a task to diff older ones nightly for changes.

He can drop that task. His company serves Claude to movers from Google Cloud with Enterprise Frontier Safeguards (EFS), a beta that Google Cloud calls Preview. Its bucket already has `OBJECT_FINALIZE` notifications on the `review-cases/` and `review-notices/` prefixes, set up so that Safety Cases and Safety Notices aren't missed. With those notifications in place, each new file and each updated file under the two prefixes sends a message to the `efs-cases` Pub/Sub topic. The remaining piece is delivery to people: to get alerts, he creates a Pub/Sub subscription on `efs-cases` for the company's ticketing or on-call tool.